**Two text blocks after a click**

A result may show Claude `Clicked.` and then a second text block with a line your driver wrote. The first is the short confirmation. The second appears when the action returns one line rather than nothing, and the SDK doesn't hide any local path in it. In the beta browser toolset (Python and TypeScript SDKs), this pattern covers members outside the screenshot, `navigate`, tab and string-returning groups, `left_click` among them.